Priya maintains a small Django shop and left Claude Code fixing a checkout bug while she went to lunch. Back at her desk, the one-line status in her list of running sessions isn't enough. She wants to step into the conversation itself and work alongside Claude.

In Claude Code's agent view, the research-preview screen opened with `claude agents` that lists background sessions, this is called attaching. A background session is a full Claude Code conversation that keeps running without a terminal attached. Priya selects the checkout row and presses `Enter` or `→`. Agent view is replaced by the full interactive session, and Claude posts a short recap of what happened while she was away. She can read the recap to catch up, then type her next instruction at the session's own prompt.